# Worked Example: A Tool Call That Becomes a Task (MCP SEP-2663)

This exchange follows SEP-2663, the MCP Tasks Extension proposal (created 2026-04-27, Final; a historical record, with the current specification authoritative). A client calls a weather tool and declares the extension in its per-request capabilities, without which the server MUST NOT answer with a task.

```json
{
  "jsonrpc": "2.0",
  "id": 1,
  "method": "tools/call",
  "params": {
    "name": "get_weather",
    "arguments": { "city": "New York" },
    "_meta": {
      "io.modelcontextprotocol/clientCapabilities": {
        "extensions": { "io.modelcontextprotocol/tasks": {} }
      }
    }
  }
}
```

The server chooses to process the call asynchronously. It signals this by sending a `CreateTaskResult`, defined as `Result & Task`, where the usual `CallToolResult` would go.

```json
{
  "jsonrpc": "2.0",
  "id": 1,
  "result": {
    "resultType": "task",
    "taskId": "786512e2-9e0d-44bd-8f29-789f320fe840",
    "status": "working",
    "statusMessage": "The operation is now in progress.",
    "createdAt": "2025-11-25T10:30:00Z",
    "lastUpdatedAt": "2025-11-25T10:40:00Z",
    "ttlMs": 60000,
    "pollIntervalMs": 5000
  }
}
```

The task fields sit directly inside `result`, and `resultType: "task"` is what tells the client that it has received a task handle.

These fields are the task's seed state, its starting snapshot. The status here is `working`, which is typical but not guaranteed, so the client reads it and does not assume it. The `taskId` value is what the client passes to every later `tasks/get`, `tasks/update` and `tasks/cancel` call.

To learn the outcome, the client sends `tasks/get` requests. It SHOULD pace them by `pollIntervalMs`, which is 5000 milliseconds in this response. That number MAY change while the task runs, so the client takes it from the responses it receives. A client that polls more often than the recorded interval MAY be rate-limited by the server.